**Customer-managed encryption keys and access transparency audit logs**

Customer-managed encryption keys and access transparency audit logs are optional additions for eligible organizations whose data is retained under Anthropic's covered-model policy. That policy keeps prompts and outputs of Mythos-class models and other designated models for 30 days. Anthropic describes the threat model for retained data, together with the associated privacy controls, in a technical white paper published in the Anthropic Trust Center.